`browser_state` placement in a batch follows the call that caused the change. When Claude issues several browser use tool (`browser_toolset_20260801`) calls in one turn through the Claude API, this tab-and-side-effect report goes on the result of the call during which the change took place. Tab-management members (`new_tab`, `switch_tab`, `close_tab`, `list_tabs`) add a second rule: each successful result from one of them has its own block, even if an earlier result in the turn already described the same state.